**Q: `query()` vs `ClaudeSDKClient`: when would I need the second?**

Choose `ClaudeSDKClient` when you want an interactive conversation or your own Python functions in the loop. In the Claude Agent SDK for Python, `query()` is an async function that queries Claude Code and returns an `AsyncIterator` of response messages. `ClaudeSDKClient` supports bidirectional, interactive conversations with Claude Code.

Unlike `query()`, the client additionally enables two features, both of which can be defined as Python functions:

- **Custom tools** are functions that you offer to Claude, for Claude to invoke as needed.
- **Hooks** are functions that the Claude Code application, not Claude, invokes at specific points of the agent loop.

An app that depends on either feature should be built on `ClaudeSDKClient`.